`quickdesign video subtitle <video>` burns karaoke-style automatic subtitles into a video from the QuickDesign CLI (`@quickdesign/cli`). It relies on ElevenLabs ASR (automatic speech recognition) and libass, and the project's README puts the cost at about $0.03 per minute. The `--style` flag accepts `default`, `tiktok`, `minimal`, `karaoke` or `reels-pop`. The default preset uses Montserrat 65px bold, shows 5 words per line, sits at the bottom, and highlights in yellow. A local file given to the command is uploaded to R2 automatically.